**Does `NewToolRunner` return an error?**

*An experienced Go developer:* Out of habit I wrote `runner, err :=` for the Claude tool runner. I'm also unsure whether the constructor lives in the `toolrunner` package or on the client.

*Answer:* It lives on the client, in the beta namespace, and it returns only the runner. Drop the `err`. In the Anthropic Go SDK, the beta tool runner takes a slice of tools and then its params:

```go
runner := client.Beta.Messages.NewToolRunner(
    []anthropic.BetaTool{weatherTool},
    anthropic.BetaToolRunnerParams{BetaMessageNewParams: params, MaxIterations: 5},
)
message, err := runner.RunToCompletion(ctx)
```

Here `weatherTool` is a tool built with `toolrunner.NewBetaToolFromJSONSchema`, and `params` is your `anthropic.BetaMessageNewParams` request. The loop is run by a separate call such as `RunToCompletion`, and that call returns an error for you to check.